**Customer-owned storage is a prerequisite for EFS**

Customer-owned storage means a bucket of your own, and Enterprise Frontier Safeguards (EFS), in beta on Claude Platform, can't be used without one. The bucket can be on Amazon S3 or Google Cloud Storage, each with its own setup steps. To add it, open the Data retention page in the Claude Console and select **Organization** at the top. Workspaces can use the bucket once **Test setup** has passed.